With five minutes before a funding call, a chief medical officer can read only the first lines of each part of a forecast. The clinical-trial-forecast skill in Anthropic's anthropics/life-sciences repository has a report style guide that puts the most important thing first. Every section and subsection leads with the finding that most changes the decision, then gives the evidence, then the caveats. Background a specialist already knows is cut, as are restatements of earlier tables. If a paragraph could go without losing a decision-relevant fact, it goes. The bottom line states the recommendation or risk, the key numbers and conditions behind it, and the confidence. It carries about 20% more detail than a bare bullet, which is enough for it to stand alone.